An invoice-parsing service has used two tricks for a long time: it writes the opening brace of Claude's reply itself to push the answer toward JSON, and it fixes a token allowance for reasoning. After the model changes to Claude Fable 5, requests fail with 400 errors.

Both tricks are unsupported there. On Claude Fable 5 and Claude Mythos 5, adaptive thinking is always on and is the only thinking mode. Assistant prefill, which means starting the assistant's reply in the request, returns a 400 error. So does a manual extended thinking budget, written as `thinking: {type: "enabled", budget_tokens: N}`.

The developer removes the prefilled assistant text and the manual budget from each request. Switching reasoning off is no way around the change, because these two models don't support this setting either:

```json
"thinking": {"type": "disabled"}
```